At a bicycle parts retailer, a customer support agent gets three requests in one morning. One shopper wants her record corrected, another wants to start receiving promotions, and a third wants them to stop. The records live in Klaviyo, and the agent wonders whether Claude can reach them.

The Klaviyo plugin in the Claude marketplace lists six tools for profiles:

```
get_profiles
get_profile
create_profile
update_profile
subscribe_profile_to_marketing
unsubscribe_profile_from_marketing
```

Going by the names, `get_profiles` and `get_profile` retrieve profiles, `create_profile` adds one, and `update_profile` fits the correction. The second shopper's request matches `subscribe_profile_to_marketing`, and the third matches `unsubscribe_profile_from_marketing`. Subscribing and unsubscribing are therefore separate tools from updating. The Klaviyo listing also names profile insights among the things that users can ask for in chat.